**Our Workforce Identity setup for Claude Desktop on 3P lives in the Enterprise Admin Console. Developers also sign in to our org from Claude Code in the terminal. Is the desktop app's redirect URI enough for them?**

Usually not. When the Workforce Identity configuration for Google Cloud's Agent Platform (formerly Vertex AI) is managed from the Enterprise Admin Console and developers sign in from Claude Code in the terminal, add a second redirect URI, for the terminal, before they use Claude Code 2.1.345 or later. The exception is `inferenceVertexWorkforceAuthFlow` set to `broker`, which signs in through the OS identity broker. Developers then keep using their own Google Cloud credentials in the terminal, and the second URI is needed only if you allow browser sign-in.